A smart-home voice agent looks up tools in a dictionary by exact name and aborts the session on any miss. One evening it crashes because Claude Sonnet 5.5 asked for `setthermostat` when the declared tool is `SetThermostat`.

This is one of two slips that Claude Sonnet 5.5 occasionally makes. It may call a declared tool with only the letter case changed, as with `bash` for `Bash`, and it may pass a known parameter under a slightly different name. The harness, the code that runs tool calls for the model, shouldn't treat either one as fatal.

One option is to accept the call whenever the match is unambiguous. Here only one declared tool matches when case is ignored, so the agent can run it. The other option is to send back a `tool_result` with `is_error: true` stating the exact expected name.